A head of customer support watches the queue grow and wants tickets closed sooner, but not at the price of bad calls on which ones get escalated. She already runs a Claude model and asks whether a newer one would be both quicker and more accurate. A customer quoted on Anthropic's Claude Platform page ran that kind of test on Claude Sonnet 5.5. It fed the model hundreds of real support use cases, covering both replies and escalation requests. By the customer's account, Sonnet 5.5 "made fewer wrong decisions and resolved tickets faster than the Claude models we use in production today." The customer put a number on speed: "Tickets were processed 20% faster." The figure comes from that customer's own cases.